**Missing `output_tokens_details` in early streaming events**

*We moved a Claude API integration with thinking over to streaming, and our logger now records no thinking count. It grabs usage from the first events it sees. What changed?*

Your logger is looking too early. In a streamed response, the `output_tokens_details` object shows up in one place only: the final `message_delta` event. That object holds `thinking_tokens`, the portion of the billed `output_tokens` that Claude spent on reasoning, in this shape:

```json
"output_tokens_details": {
  "thinking_tokens": 163
}
```

Events before the last `message_delta` don't carry it, so the field can't drive a running thinking counter during the stream. Have the logger read the stream to the end and record the value from that final event.